**Whiteboard is one of the regular feature controllers in Zoom's Meeting SDK for Electron, like share or chat, isn't it?**

No. The Meeting SDK Electron architecture guide in the partner-built Zoom plugin, published in Anthropic's knowledge-work-plugins repository, puts whiteboard among the optional modules of the Electron wrapper. It lists five of them: raw data, webinar, AI companion, whiteboard and QA/polling. Share and chat belong to a different layer, the feature controllers, together with audio, video, participants and recording. The guide treats the optional modules as their own entry in its list of the wrapper's core layers.